**Q: What scopes cover putting videos into a Zoom Video Management playlist, seeing what's in it, and taking videos out?**

Three endpoints handle videos inside a playlist, and the granular OAuth scopes reference in the oauth skill of the partner-built Zoom plugin (`anthropics/knowledge-work-plugins`) lists them under the Videos group of Zoom Video Management. "Add playlist videos" uses `video_mgmt:write:playlist_videos`. "List playlist videos" uses `video_mgmt:read:list_playlist_videos`. "Delete playlist videos" uses `video_mgmt:delete:playlist_videos`.

Each scope is also listed with an `:admin` suffix, for example `video_mgmt:delete:playlist_videos:admin`. These are distinct from the scopes for the playlist itself, such as `video_mgmt:update:playlist`, which the reference lists for "Update playlist".